**GitHub setup for Claude Code Projects**

GitHub setup for Projects, a Claude Code feature in public beta on Pro, Max, Ultra, Team, and Enterprise plans, is mostly a one-time job rather than something repeated for each project. You connect your GitHub account to Claude once. The Claude GitHub App is installed once per repository, or a single time for an entire GitHub organization when you give it all repositories. Two situations bring you back to these steps: adding a repository that the Claude GitHub App doesn't yet cover, and adding one from a GitHub organization that enforces SSO.